**"Session idle timeout" setting in Claude for Government**

"Session idle timeout" received a higher ceiling in Claude for Government release 2026.08.26.1, which let a tenant admin set it as high as 96 hours (5,760 minutes). The default stayed at 24 hours. The release also affected existing configurations: a tenant value above 24 hours that had been saved earlier, and ignored until then, began to apply, up to 96 hours.